An application that forwards an untrusted end user's text to Claude Managed Agents (beta) in `user.message` events lets that text influence tool approvals under the `auto` policy. The server treats the relayed words as your intent and may permit a call because of them. For tools that this person should not run unreviewed, the policy to configure is `always_ask`, shown here in Python for `bash`:

```python
tools = [
    {
        "type": "agent_toolset_20260401",
        "default_config": {"permission_policy": {"type": "auto"}},
        "configs": [
            {"name": "bash", "permission_policy": {"type": "always_ask"}},
        ],
    },
]
```